**The `cache_creation` object in Claude Desktop on 3P usage data**

`cache_creation` is an object inside the provider's `usage` that holds the fields `ephemeral_5m_input_tokens` and `ephemeral_1h_input_tokens`. An LLM gateway for Claude Desktop on 3P (third-party) should return this object with both fields. Without it, the API request event in the organization's OpenTelemetry export reports `0` for `cache_creation_5m_tokens` and also for `cache_creation_1h_tokens`.